`"type": "enabled"` is the value that switches on an advisor for Claude Managed Agents sessions (beta). It sits in an `advisor` object inside the agent's `multiagent` block, next to `model`, which names the advisor model that will give strategic guidance:

```
"multiagent": {
  "advisor": {"type": "enabled", "model": ...}
}
```

The `...` stands for the chosen advisor model, and the fragment shows only the advisor part of the block. This setting accepts no `max_uses`, `max_tokens` or `caching` options.